Enum value renames and new required fields are two of the common breaking changes that the Zoom plugin's Meeting SDK Linux scenarios guide (anthropics/knowledge-work-plugins) tells bot developers to expect. For a rename, its example is an error code, handled by mapping old names to new ones:

```
SDKERR_NORECORDINGINPROCESS → SDKERR_NO_RECORDING_IN_PROCESS
```

For a new required field, its example is `app_privilege_token` becoming mandatory, and the mitigation is to add that field to the config.